One model has fast mode, Claude's faster inference configuration, available for both Messages API calls and Managed Agents on the Claude API, and again for both on Claude Models on Google Cloud (Anthropic managed). The same model is the fast mode option on Microsoft Foundry (hosted on Azure), there through the Messages API. It is Claude Opus 5.5. Two platforms leave it off their fast mode lists: Microsoft Foundry (hosted on Anthropic) and Claude Models on Google Cloud (Google managed).